**How far back a token usage query can begin**

A token usage range cannot begin before 2026-01-01T00:00:00Z on the Claude API's Get Token Usage By Dimension endpoint (beta). The first page of a query has a rolling limit as well: the start must be on a UTC day at most 456 days before the current UTC day. The start instant is included in the range and is written in RFC 3339 form with a timezone. It goes in `starting_at`, which every request to `GET /v1/organizations/analytics/usage` must supply.

```
starting_at=2026-01-01T00:00:00Z
```